Parallel tool calling drops when a Claude Messages API history answers a two-call assistant turn in two pieces. The incorrect shape, with placeholder names for the call and result blocks, is:

```json
[
  {"role": "assistant", "content": [tool_use_1, tool_use_2]},
  {"role": "user", "content": [tool_result_1]},
  {"role": "user", "content": [tool_result_2]}
]
```

Merging the last two entries repairs it. The replacement is the single message `{"role": "user", "content": [tool_result_1, tool_result_2]}`, which keeps Claude issuing multiple tool calls per response.